**Three Executives on Bluenote's Claude-Powered Agents**

Anthropic's case study of Bluenote, a builder of AI agents for life sciences organizations, quotes leaders from several companies. Three of them are profiled here.

**Fatima Sabar, CEO and Founder, Bluenote**

Sabar spoke as the person whose company selected the model. She attributed Bluenote's move to Claude to "deep alignment around reliable and responsible AI." In her field, she said, the bar is extremely high on four counts: accuracy, traceability, interpretability and data provenance.

**Kenny Speer, Vice President of Bioinformatics Software Engineering, Guardant Health**

Guardant Health is a precision oncology company that integrated Bluenote's agents across key operations. Speer said, "Bluenote's AI agents powered by Claude generate first drafts of critical documents in minutes rather than days, while intelligently flagging areas that need human expert review." He also reported a result from lab operations, where QC (quality control) agents "have boosted specialized workflow efficiency by 40-50%."

**Dr. Eliezer Katz, Chief Medical Officer, Eledon Pharmaceuticals**

Katz drew on 20+ years as a transplant surgeon, which he said taught him that time is the most precious resource for patients waiting for better therapies. He said he is excited to see reliable and intelligent AI agents redefine drug development timelines. "Across critical functions like Clinical Operations, CMC, and Safety, we can streamline operational complexity—all while preserving the quality standards that ensure patient safety," he said. Where Speer cited results at his own company, Katz described what he believes such agents can do and gave no figures.